**Q: I never wrote `enabled: true`, only a page-size cap, in our self-hosted Claude Managed Agents settings. Now agents have web access. Bug?**

That's expected behavior. A self-hosted Claude Managed Agents server has three settings that limit web tool use for every agent, and adding any one of them also turns web tools on:

- `web_tools.allowed_domains` restricts agents to listed domains and their subdomains.
- `web_tools.blocked_domains` blocks listed domains.
- `web_tools.max_content_tokens` caps how many tokens of each fetched page the model reads.

Your cap is the third one, so applying the change enabled `web_search` and `web_fetch`. Add these settings only when you want web tools on, keeping in mind that queries and URLs can then carry session text to the search service and to the sites agents read.